Retrying a refused request on another model is an example in Claude Platform's refusals and fallback documentation. It shows how to handle a refusal, meaning a request that Claude declined, with a retry that you write yourself. The pattern has three steps. Your own code detects the refusal, sends the request to a second model, and then keeps the conversation on that second model. This is one way of falling back; server-side fallback and client-side fallback through SDK middleware are the others.